A company that runs workshops wants its Windows app to split a large session into small discussion groups and bring people back afterward. Helen, the developer, needs to know how the SDK divides up who can do what.

The feature is breakout rooms, and the zoom-meeting-sdk-windows skill covers it. The skill sits in the partner-built Zoom plugin in Anthropic's knowledge-work-plugins GitHub repository. According to it, breakout rooms in the Zoom Windows Meeting SDK have 5 roles: Creator, Admin, Data, Assistant and Attendee.

Helen's starting point is the Breakout Rooms Guide at `examples/breakout-rooms.md`, which the skill describes as a complete breakout room workflow. It covers creating, configuring and managing rooms, and joining and leaving them. If a call fails, the skill points to `troubleshooting/common-issues.md` for breakout room error codes.